**The Zoom plugin and the choice of a building surface**

The Zoom plugin is a Claude plugin for planning, building and debugging Zoom integrations. It is partner-built and lives at `partner-built/zoom-plugin` in the anthropics/knowledge-work-plugins GitHub repository. According to its README, it helps choose the right Zoom surface, shape implementations, debug failures and route into the right Zoom references, and it does this without making the user read the whole doc tree first.

A surface, in this plugin's vocabulary, is one of the Zoom products or interfaces that an integration can be built on. The skill named `plan-zoom-product` handles the choice among them and explains the tradeoffs. It is meant for a specific product idea or integration goal, and it decides among nine candidates: Zoom REST API, Webhooks, WebSockets, Meeting SDK, Video SDK, Zoom Apps SDK, Phone, Contact Center and MCP.

Before comparing candidates, the skill has Claude work out what the user is actually trying to achieve. Claude then sorts the problem into one of seven kinds: automation, embedded meetings, custom video, in-client app behavior, event delivery, AI tooling, or support/phone/contact-center work.

The result that the skill specifies has five parts. It opens with the recommended Zoom surface and continues with the supporting components required. Key tradeoffs and constraints come third, followed by a suggested implementation sequence. Links to the skills relevant for the next step close the answer.